**Q: Which PagerDuty Events v2 call fires an alert, and what comes back?**

`POST /v2/enqueue` on `https://events.pagerduty.com` is the call, as documented in the endpoint reference of the `pagerduty-api` skill in Anthropic's claude-tag-plugins repository. That one endpoint covers three actions: it can trigger an alert, acknowledge it or resolve it. It returns HTTP status `202` with a body of this form:

```json
{"status":"success","message":"Event processed","dedup_key":"..."}
```

The response includes a `dedup_key`, the key PagerDuty uses to group events that belong to the same incident. Code that checks the result should look for `202`, since that is the status the reference gives for this endpoint.